**Oops: the system message I appended three turns ago says "max 500 words" and I meant 50. Can I just fix the typo in my stored history?**

Leave it and append a correction. In the Claude Messages API, editing or removing a mid-conversation system message you already sent invalidates the prompt cache from that point forward. On models with preserved thinking, it also invalidates every later thinking block, and the request can get a 400 error. After the latest user turn, add:

```json
{ "role": "system", "content": "Correction: keep replies under 50 words." }
```

When a limit is meant for a single reply, send it as a turn-scoped message from the start, with `clear_at: "next_user_message"` (beta header `mid-conversation-system-clear-at-2026-08-21`), and leave it in place afterwards.